**Q: I run a small Shoptet store and someone mentioned there's a Claude plugin for it. What kinds of jobs does it actually cover?**

The plugin is Shoptet Sales & CRO Skills - Automations.app, listed in the Claude marketplace, and it bundles ten Shoptet skills. Its listing names the areas those skills address: storefront audits, product variants, checkout and shipping, coupon profitability, opt-in capture, lifecycle email, Multishop, shopping feeds, and conversion testing. So if your question is whether a discount code is paying for itself, coupon profitability is one of the listed topics. If you want to collect sign-ups from visitors, opt-in capture is on the list, and lifecycle email appears alongside it.